`runner.AllStreaming(ctx)` and `runner.LastMessage()` together form the complete consumption pattern for the beta streaming tool runner in the Claude API Go SDK. The outer loop yields `events` with an error, the inner loop yields single events with an error, and the last message is read afterward.

```go
for events, err := range runner.AllStreaming(ctx) {
    if err != nil { log.Fatal(err) }
    for event, err := range events {
        if err != nil { log.Fatal(err) }
        fmt.Print(event.Delta.Text)
    }
}
message := runner.LastMessage()
```

The `runner` comes from `client.Beta.Messages.NewToolRunnerStreaming`, and `event.Delta.Text` is empty for any event that is not a text delta.